**Can one inbox feed both user follow-ups and fetched pages into Claude's system role?**

*My harness queues everything that arrives during a tool run, including chat follow-ups and pages we fetched. I was going to flush the lot as one system message.*

Split the queue first. With the Claude Messages API, a `role: "system"` message placed after the tool results can deliver what the conversation's own end user typed while Claude was busy, and the turn doesn't restart. That use covers the end user's input only. Fetched pages, tool output, retrieved documents and other third-party content belong in `tool_result` blocks.

Claude Sonnet 5.5 and Claude Haiku 5.5 are exceptions to the relay pattern. They might treat a system message right after a tool result as untrusted and ignore it. For those two, add the user's words as a `text` block after the last `tool_result` in the same `user` message.